Hannah leads an engineering team and wants a second pair of eyes on anything that changes what customers experience. Her first idea was to require sign-off for every prompt draft, which slowed her writers to a crawl.

In Managed Agents the better place for that gate is the pinned version number, meaning the explicit agent version that production callers pass when creating sessions. The `agents.update` call has no built-in approval workflow, and any key in the workspace can use it. Creating versions is therefore treated as exploratory work. Updating the production pin is the change that goes through review.

Hannah keeps the number in the config that tells production callers which version to pass, and edits to that value follow her normal review process. The gate holds only when callers really pin, as in `agent={"type": "agent", "id": AGENT_ID, "version": 1}`; a bare agent ID follows the latest version.